**Building a chat alert for scheduled agent failures. Where in the webhook payload is the ID I look up?**

Read `data.deployment_run_id`. Claude Managed Agents (beta, `managed-agents-2026-04-01`) puts the run ID there on `deployment_run.*` webhook events, which report the outcome of a scheduled deployment's trigger. Pass that ID to `client.beta.deployment_runs.retrieve(run_id)` to get the full record, including the `error` of a failed run. In Python, with the webhook body parsed into a dict named `event`:

```python
run_id = event["data"]["deployment_run_id"]
run = client.beta.deployment_runs.retrieve(run_id)
print(run.created_at, run.session_id or run.error.type)
```

Manual runs don't emit `deployment_run.*` webhook events, so this alert covers scheduled runs only.